**Q: What's in the final `/macro-rates` output from the LSEG plugin, and in what order?**

The dashboard from the `/macro-rates` command in the LSEG Financial Analytics Plugin has six parts: a macro summary table, the yield curve with slope metrics, the real rate decomposition, a swap spread table, historical context, and an overall macro-rates assessment of 2-3 sentences. For ordering, the command tells Claude to lead with the overall macro assessment and then detail each component, so the short verdict comes first and the supporting tables and metrics follow. Claude is also told to present everything as a dashboard with clearly labeled sections.